Position 7 in one dataset and position 6 in another can refer to the same variant. For the sickle cell variant of human hemoglobin, the UniProt notes use 7 while the 3D structure uses 6. Numbering mismatches like this are a reason to verify a known case whenever Claude merges datasets. Checking whether Claude caught this offset is a step in lesson 34 of Claude Academy's AI Fluency for Scientists (beta).